An "invalid access token" error from a Zoom Team Chat API or Chatbot API call has a three-item checklist in the API reference of the Zoom plugin's team-chat skill. Check the app type, meaning General App OAuth versus other types. Check the scopes. Then check whether the user re-consented after scope changes. The Zoom plugin is a partner-built Claude plugin in Anthropic's knowledge-work-plugins GitHub repository.